**Putting a mod's tool schema in the prompt from the start**

A tool registered by a Claude Code mod (an extension that hooks Claude Code events) can have its schema held behind tool search. An author who wants the schema present in the prompt from the beginning gained a way to ask for that on October 7, 2026, in version 2.1.293. The author sets the option `isDeferred` to `false` when calling `$.tool.register`.

```
isDeferred: false
```